A finance analyst exports spending figures for Claude and regroups them in a spreadsheet every month. Her company has several organizations under parent organizations, and she adds those totals up by hand.

The Anthropic CLI (`ant`) has reports built for this breakdown. Version 2.2.0, released 2026-10-23, added usage and cost reports by dimension and marked the older reports as legacy. If her export script was written before that date, it relies on the older, legacy reports.

Version 2.8.0 (2026-11-09) then added parent organization filtering and grouping to the usage and cost reports, so the report itself can group by parent organization. She needs 2.8.0 or later for that. Version 2.2.0 also carried an unrelated API addition, support for message threads.